**Lookups, sorting and de-duplication in openpyxl workbooks**

To look up a value, Anthropic's xlsx skill has Claude combine `INDEX` and `MATCH`; to sort, filter or remove duplicates, it has Claude do the work in Python first and then write the cells. Two problems rule out the newer route. The runtime's LibreOffice cannot evaluate the functions at all, and a version able to do so would populate just the top-left cell, since openpyxl files lack spill metadata. The functions banned on these grounds are `XLOOKUP`, `XMATCH`, `SORT`, `FILTER`, `UNIQUE` and `SEQUENCE`.